Testing for null is not the way to decide whether a Claude Tag setting belongs to a Slack channel or was inherited by it. What settles the question is the settings level the value came from, which the Claude API reports both in a default read and in a read with `include_inherited=true`. In the response of the beta Get Slack Channel endpoint, GET `/v1/organizations/claude_tag/slack_channels/{id}`, that information is given in `sources`.